**Picking one Fable model in a third-party deployment**

Choosing a specific Fable model for Claude Desktop in a third-party deployment takes two entries in `inferenceModels`: the existing `fable`, plus one carrying the model's exact ID with `anthropicFamilyTier` set to `fable`. The reason dates from v4.23118.1, released 2026-11-09, which made `fable` ask for the newest Fable model unless the gateway's `/v1/models` lists an ID `fable` or a model tagged Fable. Where the gateway doesn't serve that model, requests can fail.